An advisor who wants one security traded for many client households together will not get those trades aggregated by the portfolio review workflow in Claude for Financial Advisors. The workflow is designed around a single household, so Claude is instructed to record the gap as a known limitation instead of trying to combine the trades. The practice being excluded is called block trading, and the skill that excludes it is portfolio-rebalance-review.